**A Confidential spreadsheet added to a Claude project**

Suppose someone adds a spreadsheet labeled Confidential to a project in Claude. This is the example Anthropic used on Dec 9, 2026 to show how Microsoft Purview sensitivity labels surface in beta for eligible Claude Enterprise organizations. The record of that upload can include the label's ID. That record is the spreadsheet's upload event in the Activity Feed, available through the Compliance API.